**A large tool result that lingers before it is cleared**

Seeing a bulky tool result remain in context for several turns is expected when tool clearing is on and the conversation is still under its threshold. A Claude Cookbook example dated August 9, 2026 held about 148.5K to 149.9K tokens from turn 2 through turn 5, then shed 135,051 tokens on turn 6 as later content carried the total over the limit. The setting behind that delay was a 150K-token trigger on `clear_tool_uses`, part of the Claude API's beta context editing feature.